Version 1.12.0 of the `ant` CLI, Anthropic's command-line tool, added API support for Managed Agents deployments and environment variable credentials. It was released on 2026-06-09, the same date as version 1.11.0. Deployments received further coverage in version 1.14.0 (2026-06-30), which added agent and deployment webhook events.